Lucía builds an internal admin tool with a button that retires bot identities. While writing the HTTP wrapper, she needs to settle two things: whether a version header is mandatory, and what comes back when the call works.

The button calls the Claude API's Archive Service Account endpoint, `POST /v1/organizations/service_accounts/{service_account_id}/archive`. It accepts an `anthropic-version` header, which is an optional string. If she chooses to send it, it looks like this:

```
anthropic-version: 2026-10-21
```

On success the endpoint responds with HTTP 200 and a `ServiceAccount` object, which represents a named non-human identity within the caller's organization. Lucía can read values such as `name` and `archived_at` from that object to confirm the result on screen. Authentication is not optional: the request needs an OAuth access token with the `org:admin` scope, and Admin API keys are not accepted.